**Preparing a device and its SSH hosts for preinstalled programs**

Other Claude Desktop settings can end up switched off if a device receives the preinstalled-programs key while running a version that doesn't know it. An administrator avoids this by confirming version support on the device first. After that comes the decision about holding the device's updates, followed by installing the two programs for the device's version, the remote server and Claude Code, on the SSH hosts. Only then is it time to set `sshHostProgramsPreinstalled`.